**The Three Connectors of prior-auth-review-skill, Compared**

The prior-auth-review-skill in Anthropic's anthropics/healthcare repository reviews prior authorization requests for payers and requires three healthcare MCP (Model Context Protocol) connectors. Each has a separate job, and the skill displays a notice before and after every call.

| Connector | Purpose | Notice before the call |
|---|---|---|
| CMS Coverage MCP Connector | Medicare coverage policies (NCDs and LCDs) | "Searching coverage policies via CMS Coverage MCP Connector..." |
| ICD-10 MCP Connector | Diagnosis code validation and lookup | "Validating diagnosis codes via ICD-10 MCP Connector..." |
| NPI MCP Connector | Healthcare provider verification via NPPES | "Verifying provider credentials via NPI MCP Connector..." |

The closing notices report results, as in "ICD-10 MCP Connector completed successfully - [N] codes validated". A fourth pair of notices covers procedure codes, which are checked via the CMS Fee Schedule; that pair ends with "CPT/HCPCS codes validated via CMS Fee Schedule - [N] codes checked".

At startup the three connectors are treated alike. The skill instructs Claude to confirm that each one is configured, to show an error naming any missing connectors and exit if the check fails, and to proceed silently if it passes.

They are treated differently in demo mode. The skill's sample files contain a demo NPI and a sample member ID, and that combination triggers the mode. The NPI lookup is then skipped for that one sample provider only. ICD-10 validation and the CMS Coverage policy search are carried out as usual.